A message lands in the inbox of a vineyard's IT contractor: "We're ready to connect the harvest agents. What do we need from you?" It comes from the operator of a self-hosted Claude Managed Agents deployment, which signs workload authorization grants and trades these JWTs for access tokens at the contractor's OAuth authorization server.

As that server's administrator, he replies with four items: the exact issuer URL, the token endpoint, the scope names, and the client ID if he registered a client.

His reply needs one more statement. He says whether any service on those ports, or on the ports of the MCP server that the agents will call, trusts the deployment's network. An admin API is one example of such a service. This handover is the last step in trusting the deployment, and it also applies to administrators who follow the separate Keycloak setup guide.